A chess-coaching app on `claude-opus-5-6` handles failed Claude API calls with a lookup table keyed on error codes. One failure never finds its row: the 400 returned when something earlier in the conversation changed after Claude produced a thinking block, which is called a prefix check failure.

The table can't catch it. All 400 errors share the type `invalid_request_error`, and this one arrives without an `error.details.error_code`. What identifies it is the `message` field. Matching error text is normally discouraged, and this error is the exception. In Python, with `message` holding that field:

```python
is_prefix_failure = "The block is bound to a different conversation" in message
```

Keep the match that narrow. Everything else in the message can change, including the sentence that names what differed, such as `system` or `tools`.